Claude Fable 5 stood out in two ways when Base44, the vibe-coding platform, tested it, according to Anthropic's July 2026 customer story. It finished tasks in far fewer turns. It also built more complete apps from the first prompt, including edge cases that earlier models had skipped. These results led the team to give it work previously reserved for its most senior engineers.